Claude, Claude Code and Claude Cowork let Scale-stage founders keep scaling the same way they built, according to Anthropic's Founder's Playbook for AI-native startups. The guide suggests using Claude to build a list of things only the founder should be doing at this stage. That list could include product narrative decisions, board relationships, enterprise deals and founder-to-founder conversations. Anything not on it is a candidate for delegation or for Claude Cowork automation.